A freelance web developer on macOS reorganizes client folders often, sometimes renaming or deleting the directory that an open terminal is sitting in. From such a terminal, his background tasks wouldn't start, so he got into the habit of changing to a folder that still existed first.

Those tasks are Claude Code background sessions, conversations that run without a terminal attached and appear in agent view (`claude agents`, research preview). They need Claude Code's background service to be running. Claude Code v2.1.246 started that service from the user's home directory. As a result, on macOS and Linux, a starting directory that had been deleted or moved no longer blocked the service's start.

Moving to v2.1.246 or later removes a missing starting directory as a reason for the background service failing to come up on his Mac.